A laundromat chain's machine-status server is written in a language where no login library picks the signing key for Claude account tokens. Sign in with Claude (beta) supports verifying an ID token's signature by hand. The token's header names the algorithm (`alg`) and the key (`kid`), and the checks run in this order:

1. Fetch the keys from the `jwks_uri` in the discovery document.
2. Reject any `alg` other than the **ID token signing algorithm** on the app's **Settings** tab in the Claude Console. During an algorithm switch, accept ES256 and RS256.
3. Pick the key whose `kid` and `alg` match the header.
4. With no match, fetch the keys again, since they rotate.
5. With still no match, reject the token.
6. Verify the signature with that key, using a cryptography library.

Checking the token's claims comes afterward.